**Q: Can I do MCP Registry HTTP verification against a host on my internal network? And does IPv6 matter if the site works over IPv4?**

An internal host won't work. The official MCP Registry (in preview) deliberately refuses addresses that resolve to loopback, private, link-local, or carrier-grade NAT ranges, so `/.well-known/mcp-registry-auth` has to be reachable at a public address.

IPv6 can matter as well. An `AAAA` record (the DNS record for an IPv6 address) that points at an unreachable address is among the usual causes of a failed `mcp-publisher login http`. Verification fails when the Registry can reach none of the domain's public addresses, even when IPv4 works in a browser. Check where your `AAAA` record points.